**Q: My month-end routine is mostly sorting bank and credit card activity and checking it against statements. Can the Intuit QuickBooks Plugin for Claude handle that part?**

It can. You start by connecting your bank and card accounts. From there, the Intuit QuickBooks Plugin for Claude lets you categorize and match transactions as they arrive, and reconcile each account to its statement. The plugin, which brings QuickBooks Online bookkeeping into Claude, also covers upkeep of your records: you can use it to keep your chart of accounts, products, customers and vendors current.